**Availability of the Plugins API**

Anthropic's Plugins API, including its List Plugin Versions endpoint (`GET /v1/organizations/plugins/{plugin_id}/versions`), is available to Claude Enterprise organizations only. Two groups are excluded explicitly. Claude Platform organizations, also called Claude Console organizations, cannot use it. Organizations with HIPAA readiness enabled cannot use it either, so being on Claude Enterprise is necessary but not always sufficient.